**Q: I always figured the TypeScript Agent SDK hands over MCP structured output at any size, but a huge result came back with `structuredContentOmitted: true`. Is there a cap?**

Yes, on Claude Code v2.1.287 or later. If an MCP tool's `structuredContent` exceeds 1,048,576 characters once serialized to JSON, Claude Code removes it from `tool_use_result` on the user message and puts `structuredContentOmitted: true` there instead.

Two kinds of tools are treated differently. Those served by in-process SDK servers have no cap, so the full object arrives. A tool that declares an MCP Apps `ui://` resource in its `tools/list` entry gets a higher limit of 8,388,608 characters on Claude Code v2.1.295 or later; on versions before v2.1.295 such a tool is exempt.